A project maintainer starts each day checking the overnight test results, the error reports and the support threads one by one, and wants it all in a single place. At the MacCoss Lab, Claude Code generates a summary email each morning for Brendan MacLean, principal developer of the Skyline protein analysis software. It shows test failures, exceptions and open support threads pulled from Skyline's nightly test infrastructure, and it lands in his inbox before he sits down to work. Behind it is an MCP server, an integration that gives Claude access to real data, which Claude wrote in Python. The server draws from three separate relational data streams on a LabKey Server, from team email, and from code with release tags on GitHub.